A platform engineer has a lead agent handing out jobs. For pull request checks this works well, but on a framework migration each fresh helper has to relearn the same service from nothing.

Anthropic's post "Multi-agent coordination patterns" (April 10, 2026) frames the choice around how long workers need to maintain their context. Orchestrator-subagent, where a subagent handles one bounded subtask and then terminates, suits subtasks that are short, focused and produce clear outputs. A code review check runs its analysis, generates a report and returns within a single invocation. Agent teams, whose workers stay alive across assignments, suit sustained, multi-step work. In a codebase migration each teammate becomes familiar with its service's dependency graph, test patterns and deployment configuration.

The post's rule is that when subagents need to retain state across invocations, agent teams are the better fit. That describes his migration.